# Choosing how to run Claude Code automatically

Claude Code has three ways to schedule work, and a separate integration for CI. The main thing that separates them is where the work runs.

| Your need | Feature | Where it runs |
| :- | :- | :- |
| The job must continue with your laptop shut | Cloud scheduled task (formerly called a routine) | Anthropic-managed cloud infrastructure, or your organization's self-hosted environment when routed there |
| The job needs files stored on your computer | Desktop scheduled task | Your machine |
| The job belongs to a terminal session you already have open | `/loop` and in-session scheduling | Your machine, inside that CLI session |
| The job should be part of CI and respond to repository events | GitHub Actions | Your CI pipeline |

**Start with the laptop.** Among the three scheduling options, the cloud scheduled task is the one that keeps working when the lid is closed. The other two are local.

**If local is acceptable, ask what the job touches.** A folder of drafts or data on your own disk points to a Desktop scheduled task, which has access to local files. Work that you want scheduled within a live CLI session points to `/loop`.

**If a repository event starts the work, you have two candidates.** The GitHub Actions integration puts Claude in your CI pipeline. A cloud scheduled task can also carry a GitHub trigger for events such as pull requests or releases.

Check availability before committing to the cloud option. Cloud scheduled tasks in Claude Code are in research preview, including on Enterprise plans, so behavior, limits, and API surface may change. They are offered on Pro, Max, Ultra, Team, and Enterprise plans. On Team and Enterprise, the **Scheduled tasks** toggle at **Organization settings > Capabilities > Remote sessions** must be on.